# Decision Guide: Should You Turn On `permissions.denyInsteadOfPrompting`?

Claude Code's `permissions.denyInsteadOfPrompting` setting decides what happens to a tool call that needs your approval. Ordinarily such a call waits at a permission prompt. With the setting at true, Claude Code denies the call and lets the turn carry on. Three questions help with the choice.

**Will anyone be present to answer prompts?** If the session runs unattended, a permission prompt halts it until someone returns. Turning the setting on means those sessions stop less often, because the waiting call is denied and work proceeds.

**Do you want Claude to ask you things?** Enabling the setting also removes Claude's question and plan tools. Anthropic's advice is to leave it off when you want Claude to ask. A session in which you expect to answer Claude's questions is a poor fit, even if fewer interruptions sound appealing.

**Who is making the decision?** There are two places the value can come from. You can set it yourself in your user settings, or an organization can set it in managed settings. A repository cannot set it for you, so working in a particular project does not switch it on.

| Situation | Choice |
|---|---|
| Unattended session, no questions from Claude needed | Set it to true |
| You want Claude to ask questions | Leave it off |
| You want Claude to keep its plan tools | Leave it off |